A Claude Tag channel object in the Claude API carries both its own `id` and, nested under `slack`, the identifiers that Slack assigns:

```json
"slack": {
  "channel_id": "C0456EFGH",
  "workspace_id": "T0123ABCD"
}
```

When looking up one channel on the beta List Slack Channels endpoint, the value to send is the Slack-assigned `slack.channel_id`, here `C0456EFGH`, and never the object's `id`. It must identify a channel of the workspace being queried, and it is passed as the `slack_channel_id` query parameter.